Setup scripts at a tabletop-miniatures retailer are rerun on every deploy, and a developer is tempted to drop one more command into the Mac script for the stock-advice agent, which keeps notes between sessions.

This command should stay out of it. For memory stores in Claude Managed Agents (beta), a macOS host running a self-hosted worker needs `/etc/synthetic.conf` to map the name `mnt` to the directory that holds `memory`:

```bash
printf 'mnt\tSystem/Volumes/Data/mnt\n' | sudo tee -a /etc/synthetic.conf
```

Every run appends another line, so it must be run only once. The command prints the line it adds. The `\t` matters too, because the file needs a tab between its two columns.

Look at the file beforehand with `cat -et /etc/synthetic.conf`. If `mnt^ISystem/Volumes/Data/mnt$` appears, the step is done, and any other `mnt` line means stop.